Someone about to write a new Claude for Legal plugin, or edit an existing one, needs to know which design choices most affect the quality of what the plugin produces. Anthropic collects those principles in a deliberately short document that declines to be a style guide. That document is `CONTRIBUTING.md`, kept in the GitHub repository anthropics/claude-for-legal, which holds reference agents, skills and data connectors for legal workflows.